**Questions and answers: stress-testing a retirement plan with Claude Opus 5.5**

**What does a stress test do?**
Claude Opus 5.5 runs a personal financial plan against a full range of possible outcomes. It follows how each risk cascades through the rest of the plan and builds a working model that you can adjust yourself.

**Which documents are required?**
Upload tax returns, investment account statements, Social Security benefit estimates and a breakdown of monthly expenses.

**Do I have to wait while the model runs?**
No. Financial modeling spans many variables and scenarios, and you can start another task from the Claude sidebar in the meantime. Watch the dot or icon beside the running task, because it changes when the task needs attention.

**What can I download afterward?**
Opus 5.5 produces spreadsheets of the model. A retirement spreadsheet can include adjustable inputs, Monte Carlo results (summaries of simulated outcomes), a Roth conversion schedule, a withdrawal sequence and tax projections for each year.

**How do I keep refining it?**
Open the spreadsheet in Claude for Excel. There you can alter an assumption, try a new scenario or extend the projections without rebuilding anything. A typical request is: "I want to play with the inflation assumptions. What happens to the withdrawal sequence if we get a 5% inflation year in 2029?"

**Does this replace a financial advisor?**
No. The outputs come only from the documents and inputs you provide, together with general financial principles. Before acting on any strategy, review it with a qualified financial professional, such as a fee-only financial planner or CPA.